Inside `make_confirm()`, the example approval factory for Anthropic's browser toolset (beta, Python SDK; `makeConfirm()` in TypeScript), the set of approvals is a local variable:

```python
def make_confirm() -> Callable[[BetaConfirmContext], bool]:
    granted: set[tuple[str, str, str]] = set()

    def confirm(context: BetaConfirmContext) -> bool:
        ...  # checks and updates granted

    return confirm
```

Every invocation creates an empty `granted`, so the returned callable starts with no approvals. Invoke the factory once per toolset, and build a separate toolset for each user.